Enterprise Frontier Safeguards (EFS) for your customers, a beta capability that puts customers' safety data in a bucket that you or they hold, supports 16 models:

- Fable: `claude-fable-5-2`, `claude-fable-5-1`, `claude-fable-5`
- Opus: `claude-opus-5-6`, `claude-opus-5-5`, `claude-opus-5`, `claude-opus-4-8`, `claude-opus-4-7`, `claude-opus-4-6`, `claude-opus-4-5-20251101`
- Sonnet: `claude-sonnet-5-6`, `claude-sonnet-5-5`, `claude-sonnet-5`, `claude-sonnet-4-6`
- Haiku: `claude-haiku-5-5`, `claude-haiku-4-5-20251001`